**Clearing the OAuth state after verification**

So that an OAuth `state` value is used only once, a callback handler deletes it from the session as soon as verification succeeds. A state that remains in the session can be reused. The order of operations is to verify the state, delete it, and then exchange the authorization code for tokens. One line performs the deletion:

```javascript
delete req.session.oauthState;
```

This cleanup appears in the `/callback` example on the OAuth state-parameter page of the Zoom plugin, the partner-built Claude plugin for planning, building and debugging Zoom integrations.